Only repetitions that finished with an ok status count toward a case's score when a Claude app's eval is summarized without a report builder. For each case, the primary metric is averaged over those reps separately for every variant, and the result is listed next to the case and its split. These are the numbers a builder would have written to `trajectory/scores.tsv`. In the claude-api skill, this summary is the markdown table delivered on machines lacking both `node` and `bun`.